**Why do I get a 400 when I try to download a PDF I uploaded to Claude's Files API?**

The Files API doesn't give you back your own uploads. Downloads work only for files that skills or the code execution tool created, such as a chart generated from your dataset. Requesting the content of a file you uploaded yourself returns a 400 error, which is what you're seeing.

The file's metadata tells you which case applies. A file can be downloaded only when its metadata shows `"downloadable": true`, and generated files have that value. In the Python SDK you can inspect the metadata before attempting a download:

```python
file = client.files.retrieve_metadata(file_id)
print(file)
```

If you'll need the original PDF again, keep your own copy of it.